**Channel resource and workspace resource compared**

Anthropic's Terraform provider manages Claude's Slack settings at two levels through the Claude Tag API (beta, Claude Enterprise organizations only). The two resource types look alike and behave differently in several places.

| | `anthropic_beta_claude_tag_slack_channel` | `anthropic_beta_claude_tag_slack_workspace` |
|---|---|---|
| Purpose | Sets a channel up in Claude Tag and manages its settings | Manages settings of a workspace that is already set up, such as one an organization owner connected |
| Target named by | `slack`, holding Slack's own IDs | `id`, holding Claude Tag's `slws_` ID |
| ID for an `import` block | `slch_` ID | `slws_` ID from List Slack Workspaces |

A channel resource names its target and its behavior like this:

```hcl
resource "anthropic_beta_claude_tag_slack_channel" "oncall" {
  slack = {
    workspace_id = "T01ABCD2EFG"
    channel_id   = "C0123456789"
  }

  settings = {
    enabled = true

    instructions = <<-EOT
      Reply in the thread.
      State the next step last.
    EOT
  }
}
```

**The shared risk.** When the channel or workspace is already set up, the first apply erases each stored setting that `settings` does not mention. Nothing brings those values back, and their loss can switch Claude on or off. Either spell out the settings you want to keep, or write an `import` block instead of a resource block, which preserves what is stored.

**The difference in consequences.** Destroying a workspace resource is mild: the workspace remains, and so do its settings. Channels need more care. Editing `slack` so that it names another channel replaces the resource, and if deletion protection is off, the original channel is removed and its sessions and memory are deleted irreversibly.